The listing for Airwallex AgentOS, a plugin in the Claude plugin marketplace, illustrates what users can ask for in plain language with three examples. The first is setting up invoices from a PO, meaning a purchase order. The second is onboarding suppliers from invoices. The third is checking the current cash position across currencies. All three are presented as actions taken across a user's Airwallex account.